Producing more ads and more creative variations across campaigns as demand for content rises is the reason given for the dedicated GPU capacity in Higgsfield AI. The claim comes from the Claude Marketplace listing for this AI creative production platform, which serves marketing teams, agencies, and filmmakers.